`block.Parsed()` is the method for reading parsed structured output from a content block in the Claude C# SDK. It applies to the response of `client.Messages.Create<T>()`, the generic call that asks Claude for JSON matching a C# type. Calling it on each entry of `response.Content`, filtering with `OfType<T>()` and taking `FirstOrDefault()` gives the first instance. Here `response` came from `Create<ContactInfo>()`, where `ContactInfo` is your record:

```csharp
if (response.Content.Select(block => block.Parsed()).OfType<ContactInfo>().FirstOrDefault() is { } contact)
{
    Console.WriteLine(contact);
}
```